Problems that occur while a Claude Managed Agents session (beta, Claude API) executes are reported as events of type `session.error`. Inside the event, the `error` object is one of 20 possible variants. Taking `unknown_error` and `model_overloaded_error` as examples, a variant identifies itself in `type` and describes the problem for people in `message`. Guidance on the client's next step comes in a third field with three possible types, `retrying`, `exhausted` and `terminal`, and that field is named `retry_status`.